**Q: I heard that the Compliance API Activity Feed dropped sign-in logging for unverified domains. Are our SSO sign-ins and our older entries gone now?**

Neither was affected. The November 13, 2026 change limited account-level activities, such as sign-outs, account deletions, and sign-ins by email link or social login, to members whose email address is on a domain that your parent organization has verified. It left two things alone:

- **SSO sign-ins** continued to be recorded as they were before.
- **Existing entries** stayed in the feed. A sign-out recorded before the change for a member on an unverified domain was not removed.

What stopped was new recording of those account-level activities for members on domains that the parent organization had not verified.